**Got `pattern=tool_schema_changed` on Claude Fable 5.1, but I diffed every `input_schema` and they all match. What else triggers it?**

Diff the descriptions. On the Claude API, the preserved-thinking prefix check verifies that what preceded a replayed `thinking` block is unchanged, and it treats a tool's name, description and `input_schema` together as the definition. When a definition changes mid-conversation, the finding is `prefix_binding_mismatch` with `pattern=tool_schema_changed`. The API uses that one word for a description edit and for a schema edit alike, so the label does not tell you which of the two moved. With matching schemas, a reworded description is the thing to look for.